A person who wants to look through the BioRender library, locate files of their own, or create a new scientific figure can do each of these without leaving Claude. The Claude marketplace listing that offers this is BioRender, a connector summarized in one line: "Search the BioRender library, find your files, and generate new scientific figures directly from Claude."